**Q: I'm new to this and trying to get a feel for how big the DevRev plugin for Claude is. How many tools does it come with, and is there anything beyond the issue and ticket stuff?**

The DevRev plugin lists 14 tools in total on its Claude marketplace page. Ten of them deal with three record types in a DevRev workspace: four for issues, three for tickets and three for enhancements. The remaining four fall outside those groups:

- `get_part`
- `hybrid_search`
- `get_org_user`
- `fetch_object_context`

So the answer to your second question is yes. Besides the enhancement tools (`get_enhancement`, `update_enhancement` and `list_enhancements`), you get those four additional tools. The plugin as a whole is described as a way to search your enterprise knowledge graph and manage customer-product relationships from Claude.